**If we put Claude Tag in our IT help channel, won't it start approving requests on its own? That worries me.**

Decisions stay with the owner. When a request in the IT help channel needs the owner's decision, Claude Tag files one complete ticket containing the context and assigns that ticket to the owner. The owner then reads it and makes the decision. Claude's part is preparing the handoff so that the owner receives a single ticket with the relevant details. Filing depends on the ticketing tool being connected to that channel with write access.